**Q: Whenever I have code highlighted in VS Code, it ends up tacked onto my message to Claude. Can I make that stop?**

A: You can, with a setting that Claude Code 2.1.300 added for VS Code. It is called `claudeCode.attachSelection`, and its purpose is to stop text selected in the editor from being added to your messages. That fits your case: if you tend to leave something highlighted while writing to Claude, this setting is the control that keeps the selection out of what you send. The changelog lists it as a VS Code item.